**Fetching a page only brings data in. Why would that tool need any check?**

Because the request itself goes out. Any URL an agent fetches can carry data to the site it points to, so a fetch is also a way to send information. For that reason, the recommended permission policy for `web_fetch` in Claude Managed Agents (beta) is `auto`, which has the server evaluate each call and allow it, deny it, or pause it for approval. The agent toolset defaults to `always_allow`, so set the policy explicitly. The Python entry in the toolset's `configs` is:

```python
{"name": "web_fetch", "enabled": True, "permission_policy": {"type": "auto"}}
```

Also set `allowed_domains` on `web_fetch` to only the sites the agent needs.